# Repository permissions and default source repos in @Claude: a comparison

@Claude is the agent that responds when someone tags `@Claude` in a connected chat surface, backed by remote Claude Code sessions. The `config-guide` skill of the claude-tag-troubleshoot plugin, in Anthropic's claude-tag-plugins GitHub repository, explains that two separate settings control its access to GitHub repositories and that they are easy to confuse. One setting lives on an identity profile. The other lives on an agent scope, a configuration level such as a workspace or a channel.

| | Repository permissions | Default source repos |
|---|---|---|
| Set on | An identity profile | An agent scope |
| Effect | Grants the session the ability to read, and optionally write, specific repos | Determines which repos are auto-cloned into new sessions |
| How values combine | Additive: the union across every bound profile | First-non-empty along the chain |
| Grants access by itself | Yes | No |

The combining rules differ sharply. Permissions accumulate, so a session with several bound identity profiles can reach every repo that any one of them permits. Default source repos do not accumulate. An agent scope that sets any value replaces its parent's list entirely, while an agent scope that leaves the setting empty inherits the parent's list.

One setting also depends on the other. A repo has to be permitted in an identity profile's repository permissions before it can appear among an agent scope's default source repos. Naming a repo as a default source does not by itself grant access to it, because that list only says which permitted repos get cloned into a new session.